**Q: I've been assuming each Claude model has its own quota and that fast requests just come out of it. Does that hold?**

Not for fast mode. Requests that run in fast mode (the premium option with up to 2.5x higher output tokens per second) are governed by a dedicated rate limit, separate from the standard ones.

The per-model assumption also breaks for one pair. On platforms where both Claude Opus 5.6 and Claude Opus 5.5 have fast mode, the two models draw on a single fast mode limit, so fast traffic to one uses capacity that the other would need.

The platform matters too. If you use Claude Models on Google Cloud (Google managed), your rate limits and quotas are managed by Google Cloud.